Priya maintains a nightly script for a game studio. To test whether the studio's bucket connection to the Claude API is still healthy, she repeats the call that first made the bucket available and treats a successful reply as proof. That test shows nothing. The call is Activate External Storage, a beta method of the Claude API (`POST /v1/organizations/external_storage/{external_storage_id}/activate`), and External Storage is a bucket in the organization's own cloud account that receives inference data from Anthropic.

The method verifies storage that is pending. When the storage is already available, active or draining, it comes back unchanged and no check runs at all. Priya's repeated calls therefore do not alter the storage, but they do not re-verify it either, so she should not read the reply as a fresh verification result.